**Which Line Do I Edit? Change Requests for a Go Tool Runner Program**

The excerpt below uses the beta tool runner of the Anthropic Go SDK, which manages the tool use loop with Claude. `client` is the SDK client and `tideTool` is a runner tool whose input type is `TideInput`.

```go
type TideInput struct {
    Harbor string `json:"harbor" jsonschema:"required,description=The harbor name"`
}

runner := client.Beta.Messages.NewToolRunner(
    []anthropic.BetaTool{tideTool},
    anthropic.BetaToolRunnerParams{
        BetaMessageNewParams: anthropic.BetaMessageNewParams{
            Model:     "claude-opus-5-6",
            MaxTokens: 16000,
            Messages: []anthropic.BetaMessageParam{
                anthropic.NewBetaUserMessage(anthropic.NewBetaTextBlock("When is high tide in Brest?")),
            },
        },
        MaxIterations: 5,
    },
)
```

**"Reword how the tool's input is described."** Edit the struct tag. The tool's JSON schema is generated from the struct, so no separate schema needs updating. As written, the field produces a required `harbor` property described as "The harbor name".

**"Ask about a different port."** Replace the string inside `anthropic.NewBetaTextBlock`. The opening turn is that block wrapped in `anthropic.NewBetaUserMessage`, inside a slice of `anthropic.BetaMessageParam`. Keep the Beta helpers.

**"Change the model or the token limit."** `Model` and `MaxTokens` are part of the request, so they are found in the inner struct, `anthropic.BetaMessageNewParams`, next to `Messages`.

**"Change `MaxIterations`."** Look one level up. It is a setting of the runner and a top-level field of `anthropic.BetaToolRunnerParams`, outside `BetaMessageNewParams`.

**"Move this code to a new file."** Carry the imports along with their `/v2` segment. The `anthropic` types come from `github.com/anthropics/anthropic-sdk-go/v2`. A file that also builds the tool needs `github.com/anthropics/anthropic-sdk-go/v2/toolrunner`, which provides the helper for making runner tools.